**Can I see who used a particular claude.ai project, broken out by group?**

*I want activity for one project, grouped by RBAC group, including session counts.*

You can get the per-member part only. On the Claude API's List User Activity endpoint (`GET /v1/organizations/analytics/users`, Claude Enterprise plan, `read:analytics` scope), a `project_id` filter limits each member's row to their claude.ai chat activity in that project:

```
GET /v1/organizations/analytics/users?date=2026-02-10&filter[]=project_id:{id}
```

Here `{id}` is a tagged project id of the form `claude_proj_...`. That filter cannot be combined with `group_by[]` or with an `rbac_group_id` filter, which rules out the group breakdown in this request. Session numbers aren't available either: every count in `chat_cowork_unified_metrics.sessions` is 0 on these rows, because sessions are not measured per project.